**I removed the `thinking` parameter from my Claude Messages API request to stop the reasoning. That's enough, right?**

No. Thinking (the work Claude does on a problem before answering) is on by default in the Messages API, so omitting the parameter leaves that default in place. Turning it off takes an explicit value in the request:

```text
thinking: {"type": "disabled"}
```

There's a condition attached: `"disabled"` turns thinking off only on models that accept that value, so don't treat it as a universal switch. The opposite case exists as well. Where thinking is off by default, you set `thinking` to turn it on. All of this concerns the Messages API; in Managed Agents, thinking is always on.